**Can a Managed Agent run its commands on my servers?**

We already run our own container infrastructure, and I'd like the agent's shell commands to execute there. I assumed Claude Managed Agents (beta) always used Anthropic's containers. Is that so?

**Answer:** That is the case for cloud environments, but there is a second type. An environment is the configuration template that a session references, and its `config.type` decides where tools execute. Use `"self_hosted"` in place of `"cloud"` to move tool execution into your own infrastructure. With the TypeScript SDK:

```ts
const env = await client.beta.environments.create({
  name: "my_env",
  config: { type: "self_hosted" },
});
```

This setup is called a self-hosted sandbox. `bash`, file operations and code then run in a container that you control, while Anthropic continues to run the agent loop.